Nonprofit staff who lack a technical background can still learn to use AI with confidence, which is the purpose Anthropic gives for the training in Claude for Nonprofits. That training takes the form of courses and tutorials made for nonprofits. Anthropic charges nothing for them, and a team needs no technical expertise to take them.